**Q: What kind of Visual Studio project do I create for the Zoom Meeting SDK, and how do I tell the compiler where the headers live?**

Create a new C++ Console Application. That is the starting point in the Meeting SDK Windows reference of the partner-built Zoom plugin for Claude (Anthropic's knowledge-work-plugins repository). Then open the C/C++ settings, go to General → Additional Include Directories, and add five paths:

```
$(SolutionDir)SDK\$(PlatformTarget)\h
$(SolutionDir)SDK\$(PlatformTarget)\h\meeting_service_components
$(SolutionDir)SDK\$(PlatformTarget)\h\rawdata
C:\vcpkg\packages\jsoncpp_$(PlatformTarget)-windows\include
C:\vcpkg\packages\curl_$(PlatformTarget)-windows\include
```

The first three cover the SDK's `h` folder and its `meeting_service_components` and `rawdata` subfolders. The last two are the include folders for jsoncpp and curl, the required libraries installed with the vcpkg package manager.